Hierarchical ASM JSON names its containers after the technique: cell counting data sits under `cell-counting-aggregate-document`, which holds a `cell-counting-document` list, and plate reader data follows the same pattern. Code can therefore build both keys from one technique name, reading the aggregate document first and iterating the list inside it, with empty defaults from `.get()` covering absent keys.

```python
agg_doc = asm_dict.get(f"{technique}-aggregate-document", {})
for doc in agg_doc.get(f"{technique}-document", []):
    ...
```

This is how `flatten_asm` locates its data in the flattening guide of the instrument-data-to-allotrope skill, part of the bio-research plugin in anthropics/knowledge-work-plugins.